**Choosing how widely to allow web fetches in Claude Code**

To let Claude Code fetch from any site, put either `WebFetch` or `WebFetch(domain:*)` in your allow rules. For a narrower grant, cover the subdomains of a domain with a wildcard, as in `WebFetch(domain:*.example.com)`, or name a single domain, as in `WebFetch(domain:example.com)`. Keep in mind that allowing a domain with a `domain:` rule also opens it to Bash commands running in the sandbox. Sandboxing disregards the rule only if a setting directs it to, and the managed key `allowManagedDomainsOnly` is one such setting.